**I've looked at a few plugins, and I believe Carta Investors ships with a hook as well as its skills. Have I got that right, and when does it fire?**

You have it right. The Carta Investors plugin, listed on the Claude marketplace, includes a PreToolUse hook, and the listing states that it "Runs before a tool call". So the hook's timing is ahead of the call, as the name PreToolUse suggests. It appears in the plugin's list of included items together with skills such as carta-audit and carta-co-investors and the /portco-financials-and-kpis-review command. The plugin's skills query and update investor data via the Carta MCP server.